To accelerate development workflows, engineering teams at Notion deployed Claude Code across their organization. The claim appears in the description of an on-demand webinar on claude.com, which treats the deployment as current at the time of the session and lists the daily use of Claude Code by Notion engineers among its topics. That webinar is "Building with Claude Code: Inside Notion's AI development workflow."